A weather-data cooperative has a spare Linux box and wants a Python service on it that stays up and executes whatever commands its agent issues. In Claude Managed Agents, that is an always-on worker for a self-hosted environment, built with the Python SDK's `EnvironmentWorker`:

```python
import asyncio
import os
from anthropic import AsyncAnthropic
from anthropic.lib.environments import EnvironmentWorker


async def main() -> None:
    environment_key = os.environ["ANTHROPIC_ENVIRONMENT_KEY"]
    environment_id = os.environ["ANTHROPIC_ENVIRONMENT_ID"]
    async with AsyncAnthropic(auth_token=environment_key) as client:
        worker = EnvironmentWorker(
            client,
            environment_id=environment_id,
            environment_key=environment_key,
            workdir="/workspace",
        )
        task = asyncio.create_task(worker.run())
        await task


asyncio.run(main())
```

The environment key, generated in the Console, appears twice: as the client's `auth_token` and as the worker's `environment_key`. `worker.run()` polls, dispatches and executes tools until cancelled. Wrapping it in a task gives the service a handle for shutdown, where it should cancel the task and not kill the process, so that in-flight work stops and changed memory files upload.